Eight skills divide up legal work under Polish and EU law in one Claude plugin. General requests start with asystent, case-law research belongs to orzecznictwo, register checks to podmioty and legal questions to pytanie-prawne. Editing of legal texts is done by redakcja, litigation work by spory, legal calculations such as deadlines by terminy, and contracts by umowy. The plugin containing all eight is Lawtern, whose listing says its answers are information, not legal advice.